The Claude changelog entry titled "Cyber Verification Program now takes constrained product applications" carries three labels. Its feature is Safeguards, its department is Security, and its account types are Enterprise and API. The entry describes how organizations can apply through the Cyber Verification Program (CVP) to offer constrained products, which are defensive security products on Claude whose customers can't direct the model or see its raw output.